A user asked during setup for an issues memo, minutes, consents or an org chart has three choices: paste the text, give a file path, or reply "skip for now." Skipping leaves a flagged gap in the practice profile, the saved configuration, to be filled later. Until some response arrives, the next question is held back, and Claude is to state outright that it is waiting. The instruction comes from the `cold-start-interview` skill of Anthropic's corporate-legal plugin in the claude-for-legal repository.